A vendor of help-desk software deploys its Claude agent in whichever cloud each customer already uses. The agent should drop to lighter work once a ticket's hard diagnosis is over, and the vendor needs to know where that switch can run.

Per-message effort changes the effort level partway through a conversation by way of a system message, keeping the prompt cache. It is in beta on every platform that offers it: the Claude API, Amazon Bedrock, Amazon Bedrock (bedrock-runtime), Claude Platform on AWS, Claude Models on Google Cloud in both the Anthropic managed and Google managed forms, and Microsoft Foundry.

The beta value is `mid-conversation-output-config-2026-07-01`, sent as a header, or in the request body's `anthropic_beta` array on bedrock-runtime. Supported models vary by platform. Claude Opus 5.5 is supported on all of them, which suits this vendor.